The QuickDesign skill (anthropics/claude-plugins-community) tells Claude to leave quality-upgrade words out of avatar edit prompts for user-generated-content (UGC) ads. The list covers "photo-realistic", "high-resolution", "8K", "high definition", "studio quality", "professional photography", "sharp focus", "perfect lighting" and "magazine cover quality". In their place it wants phrases that anchor the look of the avatar photo, `@Image1`, such as "Match the lighting, grain, and casual phone-selfie quality of @Image1 exactly" or "Preserve the existing photographic quality and color cast of @Image1".